# Experiment plan: comparing two thinking display settings on the Claude API

**Question.** A tutoring chat app streams Claude's answers with thinking on. The team wants to know whether the `display` field on the thinking configuration, which selects what streams while the model thinks, should send a readable summary or nothing readable.

**What kind of change this is.** Thinking display, like streaming and caching, is a request and display setting. Levers in this group aim to cut the wait, or the portion of it that anyone sees, and leave the model's abilities alone. A display setting affects how long the wait feels more than how long it lasts.

**Arm A: readable summary.** A summary suits a chat UI. The risk is timing: some models release the summary only after thinking finishes, in which case the student looks at an empty screen for the whole thinking phase anyway.

**Arm B: nothing readable.** This can bring the start of the final text forward. It does not shorten the thinking, which still runs in full. Only the text that follows the thinking can begin sooner.

**Metrics for each arm.**

| Metric | Role |
|---|---|
| Time until the student first sees anything | Primary measure |
| Time to first text of the answer | Tracked alongside |
| Time to finish | Tracked alongside |

The two secondary timings matter because a display setting can delay the answer itself. An arm could show something early and still deliver the answer later.

**Quality gate.** Both arms go through the team's eval, its test set for answer quality, exactly as any other latency change would.